**Q: I've only ever used AI tools to ask questions and get text back. Claude is basically the same kind of chatbot, isn't it?**

Anthropic describes it differently. Its Claude product overview page calls Claude "more than an AI assistant" and presents it as a collaborator "you can put to work on real tasks, not just questions." You point Claude to the files and tools you want it to access, then state a goal or outcome in plain language, and it gets to work. What comes back can be a real file, such as a document, a spreadsheet or a set of slides. You remain responsible for the last step: you review the file, edit it and sign off on it.